A transition table that an agent can read, modify and hot-reload under policy is the recommended home for an application's state machine. Getting there means extracting the state machine from routes, service methods and background jobs and representing it as data, which makes the control logic explicit instead of scattered. This practice is advice from the Datadog team, listed in Anthropic's July 21, 2026 article about Datadog's Temper kernel.